A connector known in one place as "mcp-atlassian" and in another as "Atlassian MCP server" appears in Claude API usage results simply as "atlassian". Someone reading the report should therefore look for the normalized name rather than either original label. This name normalization across sources is done by Get Connector Usage, the beta `GET /v1/organizations/analytics/connectors` endpoint that Claude Enterprise organizations call with a `read:analytics` API key.